**Q: My office manager answers a lot of our mail before I get to it. Am I right that the inbox-manager skill in Anthropic's Small Business plugin skips drafting replies to those?**

Yes. The skill's email digest has a section called "Covered by someone else" for threads that a colleague already answered. Each thread gets one line, and no draft is written. A line from the skill's fictional example reads:

```
Nguyen warranty question — Teresa answered it 9:15am
```

Replies that the skill does draft appear in a separate section, "Drafted and waiting." That section lists the sender and a one-line summary of each reply, grouped where replies are similar. The same example groups them like this:

```
3 scheduling replies (Dana Whitfield, Corley, Nguyen)
2 supplier confirmations (Ferguson, Johnstone)
```